New to clinical research, a nurse wonders which of the notes and readings she records during study visits count as original evidence for the trial. The NIH/FDA clinical trial protocol template for Phase 2 and 3 IND/IDE studies, included with the clinical-trial-protocol skill in Anthropic's anthropics/healthcare repository, calls this material source data. Section 10.1.9.1 defines source data as "all information, original records of clinical findings, observations, or other activities in a clinical trial necessary for the reconstruction and evaluation of the trial." The test in that definition is whether the record is needed to rebuild and assess what happened in the trial. The template also names a digital category: electronic source data are data initially recorded in electronic form.